Seeing the same tool requested a second time can be the result of a late answer. In programmatic tool calling on the Claude API, where Claude's code calls tools through the code execution tool (`code_execution_20260120` or later), an application has about 4 minutes to send its `tool_result`. When that window is missed, Claude reads a message in `stderr` reporting "no response after 270s", and supported models such as `claude-sonnet-5-6` typically retry the call. The exception raised in the running code is a `TimeoutError`.